**Q: I'm new to this and don't know SQL. Can I still get numbers out of our Databricks tables with Claude?**

Yes, through Databricks Genie. Genie is a natural language interface that translates plain English questions into SQL queries against your data. It uses metadata about your tables and columns to understand business terminology and generate appropriate queries.

With Genie connected to Claude, you can type a question such as "What was our revenue growth last quarter?" Claude then uses Genie to generate the query and execute it, so you don't write the SQL yourself. The translation considers your table structures, column names, and relationships. Specific requests help: "Show me our top 20 customers by…" is a better start than "Analyze customers".